# Design note: what is deliberately absent from a plugin eval run

`claude plugin eval`, available in Claude Code v2.1.269 or later, doesn't reproduce an author's everyday session. Some things are missing on purpose, and knowing which ones prevents wasted debugging.

**The plugin itself, in baseline runs.** Each case runs by default both with and without the plugin, and `Δ` is the comparison between the plugin's runs and those no-plugin baseline runs. In the JSON result they sit under `cases[].arms.without`. An author who doesn't want them can turn them off:

```bash
claude plugin eval . --ablation none
```

**The plugin's agents, in baseline runs.** A plugin agent has a namespaced name: `my-plugin:code-reviewer` is the `code-reviewer` agent in `my-plugin`. Claude can dispatch it when the plugin is loaded. In the baseline, the call returns `Agent type '<plugin>:<agent-name>' not found. Available agents: ...`, listing only what exists without the plugin, such as the built-in subagents. Nothing needs fixing.

**Personal MCP servers.** These don't load in any run. Mocks, which are files under `mocks/<server>/` that answer tool calls, stand in for the plugin's servers by default. A plugin MCP tool that is missing therefore needs a mock file, unless the author grants the plugin's real servers instead. A machine with a `managed-mcp.json` file makes mocked cases fail, so those suites belong on a machine without one.

Real faults are reported separately. If all cases meet `--threshold` and the command still exits 1, a line on stderr states why, even under `--json`. A case file may have failed to load, or runs may have ended on an API error. Baseline runs count among those API errors, so every case can pass while the command fails.